USD, EUR, GBP and JPY are the currencies assigned to the country codes US, DE, GB and JP respectively when a user requests a macro and rates dashboard from the partner-built LSEG Financial Analytics Plugin. A request for DE, for instance, is paired with EUR. This country-to-currency mapping belongs to the first workflow step, "Gather Input", of the plugin's `/macro-rates` command in Anthropic's anthropics/financial-services repository.